**Reference Card: Which Older Sonnet Models Can Still Be Called?**

Sonnet version numbers are easy to confuse, and 4.5 and 4.6 have different statuses. This card covers Claude Sonnet 4.6 and several of its predecessors.

**Claude Sonnet 4.6: previous generation.** It accepts up to 1M tokens of context and produces up to 128K output tokens. It supports adaptive thinking, which is the recommended thinking mode for this model.

**Claude Sonnet 4.5 (`claude-sonnet-4-5-20250929`): retired Nov 30, 2026.** One exception matters: Amazon Bedrock's `bedrock-runtime` still serves it. A team can therefore see it working on Bedrock while it is unavailable on the Claude API.

**Claude Sonnet 4 (`claude-sonnet-4-20250514`): retired Jun 15, 2026.** Claude Opus 4 (`claude-opus-4-20250514`) left on that date too, and Claude Opus 4.1 (`claude-opus-4-1-20250805`) followed on Aug 5, 2026.

**Claude Sonnet 3.5: retired Oct 28, 2025.** Two versions share this name, `claude-3-5-sonnet-20240620` and `claude-3-5-sonnet-20241022`. Both were retired together, so swapping one ID for the other does not help.

**Claude Sonnet 3 (`claude-3-sonnet-20240229`): retired Jul 21, 2025.** Claude 2.1 (`claude-2.1`) and Claude 2.0 (`claude-2.0`) share that date.

**Where these dates hold.** "Retired" means no longer available on the four platforms that follow Anthropic's published schedule:

- the Claude API
- Claude Platform on AWS
- Claude Models on Google Cloud (Anthropic managed)
- Microsoft Foundry

Amazon Bedrock and Claude Models on Google Cloud (Google managed) run independent schedules, so the dates above cannot be assumed for them.